Keeping Anthropic's text watermark on Claude API output comes down to what the request leaves out. The watermark is the mark carried by text that supported Claude models generate. On Claude Opus 4.6, Claude Sonnet 4.6, Claude Opus 4.5, Claude Sonnet 4.5, Claude Haiku 4.5, and Claude Opus 3 (model access on request), a developer who needs it omits the sampling parameters `temperature`, `top_p`, and `top_k`. When a request gives any of them a non-default value, the text that comes back might not be watermarked.